So that your own tools get to run first, the Claude API holds back a server tool when Claude calls it in the same group of parallel tool calls as a client tool. You might see an unexecuted `web_search` call with an id starting `srvtoolu_` next to a `run_command` call with an id starting `toolu_`. The search is a `server_tool_use` block, the command that your code must run is a `tool_use` block, and the mixed response has `stop_reason: "tool_use"`.